**Delete Skill across four platforms**

The beta Delete Skill endpoint has curl examples for four platforms. All of them send `DELETE` to a URL ending in `/v1/skills/{skill_id}`, and they differ in host and credentials:

- Claude API: `api.anthropic.com`, with an API key as a bearer token
- Claude Platform on AWS: `aws-external-anthropic.$AWS_REGION.api.aws`, with SigV4 signing
- Google Cloud (Anthropic managed): `claude.googleapis.com`, with a gcloud access token
- Microsoft Foundry: `$ANTHROPIC_FOUNDRY_RESOURCE.services.ai.azure.com`, with the `api-key` header